**Our Slack has a few channels shared with outside contractors. Is there a way to decide how Claude behaves in those specifically?**

Yes, if those contractors are Slack guests. Claude Tag, Anthropic's Slack integration where you tag @Claude to hand it work, treats channels that include Slack guests separately. A dedicated setting called **Allow Claude to respond to guests** governs two things there: whether Claude answers at all, and how much access it has when it does. You pick one of three values: **Restrict**, **Channel only** or **Allow**. Restrict keeps Claude out, Channel only narrows its access while a guest is present, and Allow gives it its full configured access. Claude Tag is in beta on Team and Enterprise plans.